A rate of 1.1x standard API pricing on Claude Opus 4.6, Claude Sonnet 4.6, and later models is what a usage-based Claude Enterprise organization pays after turning on US-only inference, the setting that holds model processing on United States servers. The multiplier depends on the model: Claude Opus 4.5, Claude Sonnet 4.5, Claude Haiku 4.5, and anything earlier stay at the standard rate. One exception covers organizations that previously opted out of global routing or have US-only inference requirements in their contract, since their existing pricing terms continue.